`read_only` is a boolean on a Claude Tag Bundle credential, the secret a Bundle holds for an outside service, as returned by the beta Claude API. When it is `true`, the API cannot update or delete the credential, and a person changes it in claude.ai. Such a credential returns `path_prefixes` as null. That differs from an empty `path_prefixes` list, which in a response means every path is allowed.